**Q: Which maturities get priced when `/analyze-swap-curve` builds the curve, and what does it keep from each one?**

Six standard tenors are priced: 2Y, 5Y, 7Y, 10Y, 20Y and 30Y. A tenor is the length of the swap, so these run from two to thirty years. The `/analyze-swap-curve` command in the LSEG Financial Analytics Plugin tells Claude to call the swap pricing tool `ir_swap` in price mode for those tenors. At each tenor, Claude extracts two values: the par swap rate and the DV01, which measures how much the swap's value changes for a one basis point move in rates. This is step three of the command's six-step workflow.